# Questions and answers: how tres-wallets-upload presents the exchange flow

The tres-wallets-upload skill, from the TRES Finance plugin for Claude Code, specifies a presentation format for each stage of connecting an exchange account to Tres Finance.

**Where do the exchange options come from?**
They come from the TRES MCP GraphQL query `ledgerFilters { allValidatedExchanges { id displayName } }`, which the skill treats as the authoritative list of supported exchanges.

**How many exchanges are supported?**
There were 47 when the skill was written. Claude is told not to rely on a hardcoded list and always to run the query live.

**How is the list shown?**
It is ordered A-Z by `displayName` and offered as a native `<select>` dropdown. The dropdown can use `ask_user_input_v0` or sit inline in a `show_widget` form. A "Connection Guidelines ↗" link goes beside the label, as in the Tres UI.

**Is a widget also used for credentials?**
No. Step EX-3 rules out an HTML widget and calls for plain conversation, with fields requested one by one or in a single prompt. The prompt template lists an account name, an API key and an API secret as required, and comma-separated tags as optional. It also warns the user to keep API secrets private and not to share them in public channels.

**What appears just before the accounts are created?**
Step EX-5 shows a plain-text summary of all queued accounts. Claude is to wait there for explicit confirmation, for example "yes", "confirm" or "go ahead".